# Profile: Claude Mythos models and per-message effort, platform by platform

Per-message effort lets a system message in a conversation carry an `effort` setting in its `output_config`. It is a beta, `mid-conversation-output-config-2026-07-01`. The Mythos family shows how much availability depends on both version and platform.

**Supported versions.** Claude Mythos 5.2 and Claude Mythos 5.1 are on the list, and Claude Mythos 5 is not. They sit beside Claude Fable 5.2, Fable 5.1, Opus 5.6, Opus 5.5, Opus 5, Sonnet 5.6, Sonnet 5.5 and Haiku 5.5. A team that swaps Mythos for a smaller model should keep thinking on: `between_tools` produces a 400 on Claude Sonnet 5.5, and `disabled` produces one on Claude Haiku 5.5.

**Claude API and Vertex AI.** Sending the header is enough for any organization.

**Claude Platform on AWS.** No Mythos model has the feature here.

**Microsoft Foundry.** Mythos models qualify only on Hosted on Anthropic deployments, a limit that also applies to the Fable models and Claude Opus 5.6.

**Amazon Bedrock.** The two Mythos versions fall on different lists:

| Route | Models |
|---|---|
| Claude in Amazon Bedrock | Mythos 5.1, Fable 5.1, Opus 5.5 |
| InvokeModel API | Mythos 5.2, Fable 5.2, Fable 5.1, Opus 5.6, Opus 5.5, Sonnet 5.6 |

InvokeModel callers add the beta value to the `anthropic_beta` array in the request body, so moving from Mythos 5.1 to Mythos 5.2 on Bedrock means changing route as well as model.

**A related upgrade concern.** Claude Mythos 5.2 is one of four models, with Claude Fable 5.2, Opus 5.6 and Sonnet 5.6, on which the history-editing enforcement linked to thinking block binding applies to all accounts.